Before retiring a tunnel for good, find out which workspace holds it. Every MCP tunnel on Claude Platform, a research preview feature for routing traffic to privately hosted MCP servers, belongs to the workspace that was selected when it was created. Archiving, which permanently stops connections at once, has to be done with that same workspace chosen in the Claude Console's sidebar workspace picker. The page to do it from is MCP tunnels, at `platform.claude.com/workspaces/default/resources/mcp-tunnels`.